**Q: In the Zoom Meeting SDK Linux AI assistant example, the raw audio is sent straight to the Anthropic client, isn't it?**

No. In the AI Meeting Assistant pattern of the Zoom plugin's Meeting SDK Linux guide, the audio goes to a real-time transcription WebSocket (AssemblyAI). A subclass of `IZoomSDKAudioRawDataDelegate` forwards mixed audio from `onMixedAudioRawDataReceived` to that socket. The same class also holds an AI client, labeled for Anthropic or OpenAI, but the audio callback does not call it:

```cpp
class AIAssistantAudioDelegate : public IZoomSDKAudioRawDataDelegate {
    WebSocketClient transcription_ws;  // AssemblyAI WebSocket
    AIClient ai_client;                 // Anthropic/OpenAI

    void onMixedAudioRawDataReceived(AudioRawData* data) override {
        transcription_ws.send_audio(data->GetBuffer(), data->GetBufferLen());
    }
};
```